More than 400,000 people finished Claude training in 2026, up to Anthropic's report of July 23, on the company's free training platform for partners, Anthropic Partner Academy. A separate figure in that report counted certifications rather than training: over 36,000 consultants, spread across over 1,300 organizations, had been certified since March through the Claude Certification Program.